The wait result is the `tool_result` block with which an application answers Claude's call to the wait tool, the tool Claude uses to pause for a slow call under async tools on the Messages API (Claude Opus 4.8 and newer models). When the slow work finishes during the wait, one `user` message carries the wait result first and the outcome second:

```json
{ "role": "user", "content": [
  { "type": "tool_result", "tool_use_id": "toolu_02", "content": "A result arrived." },
  { "type": "tool_result", "tool_use_id": "toolu_01", "content": "227 passed, 1 failed: test_login" }
] }
```

Here `toolu_02` is the `wait` call and `toolu_01` is the test run.